**Q: When is Claude supposed to use Anthropic's `pptx` skill? Only when I ask it to build a slide deck?**

No, the trigger is much wider. The `pptx` skill, found at `skills/pptx/SKILL.md` in Anthropic's GitHub repository anthropics/skills, is meant for any task where a `.pptx` or `.potx` file is input, output or both. That covers creating decks, reading or extracting text, editing existing presentations, combining or splitting slide files, and working with templates (`.potx`), layouts, speaker notes or comments.

Its description says to trigger whenever the user mentions "deck," "slides," "presentation," or a `.pptx` or `.potx` filename, regardless of what they plan to do with the content afterward. Pulling text out of a deck to use in an email or a summary therefore counts as well.